A Claude API organization can have one Workspace retaining data for 30 days while its other Workspaces carry on as before, since turning on retention in the Claude Console affects only the selected Workspace. For that Workspace, and only while retention stays on, the organization gives up the coverage of its zero data retention (ZDR) arrangement.